A former teacher starting his first job at a software company is confused by how many people touch one feature before customers see it. He wants a map of who does what. Anthropic's AI-native SDLC playbook gives one in its definition of the software development lifecycle (SDLC), the process that takes software from idea to production. Most organizations, it says, run some version of the same six stages: planning, design, building, testing, deploying and maintaining. Traditionally each stage is a discrete phase with a different owner. Product managers write requirements, technical architects turn them into designs, and engineers build the designs. QA teams at regulated enterprises verify the software, release teams ship it, and operations monitors what is running. Work passes between these phases through documents, tickets and sign-offs, which accounts for the handovers he keeps seeing.